The TypeScript backend of a fitness-coaching app reads customer records through `client.beta.userProfiles`. The developer never set a beta header, yet the data on Anthropic's restrictions and bans is absent.

Some releases of the beta namespace add a user profiles beta to the `anthropic-beta` header on their own. The `user-profiles-2026-09-04` beta and earlier ones omit `enforcement_status` and `enforcement_actions` from Claude Platform user profiles, the records created per end customer. Switching to the non-beta namespace avoids this:

| SDK or CLI | Use | Instead of |
| --- | --- | --- |
| Python | `client.user_profiles` | `client.beta.user_profiles` |
| TypeScript | `client.userProfiles` | `client.beta.userProfiles` |
| C#, Go | `client.UserProfiles` | `client.Beta.UserProfiles` |
| Java | `client.userProfiles()` | `client.beta().userProfiles()` |
| PHP | `$client->userProfiles` | `$client->beta->userProfiles` |
| Rust | `client.user_profiles()` | `client.beta().user_profiles()` |
| CLI | `ant user-profiles` | `ant beta:user-profiles` |

For the coaching app, the change is to call `client.userProfiles`.